Two environments at a coffee roaster were installed differently, and the shell snippet that loads credentials for the subscriptions MCP server works in only one. Both run MCP tunnels on Claude Platform (research preview) under Docker Compose, where the origin of `TUNNEL_DOMAIN` and `TUNNEL_TOKEN` depends on the install path.

Where programmatic access was used, the `setup` service stored both values as files:

```bash
export TUNNEL_DOMAIN=$(sudo cat data/tunnel-domain)
export TUNNEL_TOKEN=$(sudo cat data/tunnel-token)
```

In the manually installed environment, they come from the tunnel detail page in the Claude Console. The **Domain** has the form `abcd1234.tunnel.anthropic.com`. Clicking the eye icon beside **Token** fetches the token, and the copy icon copies it:

```bash
export TUNNEL_DOMAIN=YOUR_TUNNEL_DOMAIN_HERE
export TUNNEL_TOKEN='eyJ...'
```

Compose takes `TUNNEL_TOKEN` from the host environment without a default, so each fresh shell and each reboot needs the export again.